The Advanced level of Anthropic's Prompt Engineering Interactive Tutorial contains the last two of the course's nine chapters. Chapter 8 is Avoiding Hallucinations, and Chapter 9 is Building Complex Prompts (Industry Use Cases). The appendix, Beyond Standard Prompting, follows them in the table of contents. The tutorial is a course on prompting Claude that Anthropic no longer maintains.